**Tracing a test failure from an AI agent**

Narrowing failures by branch, commit, author, environment or time range helps locate a problem across test runs, and looking at one test case's details, earlier failures, retries and artifacts helps debug it. Before either, a user can check that access works and see which organizations and projects are available. The TestDino Plugins README lists all of these among the things users can do through the TestDino MCP server.